**Do I have to be the person who created a Claude Tag routine to change it?**

*Asked by a new team member: "My manager set up a bunch of recurring Claude jobs in our Slack channel. Am I allowed to touch them, or is that only for her or an admin?"*

You're allowed. In Claude Tag, a routine is standing work that Claude does for a Slack channel, such as a scheduled summary, a channel watch or a pull request subscription. Managing that work is open to anyone in the channel, not just the creator. You can list the channel's routines, move one to a different time, pause it, stop it, or stop it and set up a replacement. A good first step is sending `@Claude !scheduled` to see what exists.